A deliberate 4xx from the National Park Service API is one of the demonstrations in the road trip planner quickstart from anthropics/claude-quickstarts. That vendor takes its key only in a request header, so once header injection is disabled on its vault credential, nothing swaps in the real value and the literal placeholder is sent and refused. Setting `injection_location: {header: true, body: false}` repairs the calls. Windy documents body auth alone, so the `WINDY_API_KEY` credential supports the mirror-image experiment with the two booleans reversed. The one field responsible in both cases is `injection_location`.